**Q: Read-only access to the Members page in Claude Enterprise via a custom role. Possible?**

No, the Members page in organization settings has no view-only mode. It requires the User Management admin permission, which exists only at the Manage level. Granting it lets the member invite members, change member roles, remove members, and manage pending invitations, and you can't hand out just one of those actions.

There is one limit: admin permissions can't grant or revoke the built-in Owner, Admin, or Primary Owner roles. User Management takes effect only for a member whose role is set to "Custom" and whose group is assigned the custom role.